# Briefing: What a Plugin README Should Say About Settings

**Audience:** authors of Claude Code plugins that keep per-project settings in a `.local.md` file, a markdown file headed by YAML frontmatter (structured fields between `---` lines).

**Basis:** the plugin-settings skill of the plugin-dev plugin, in the anthropics/claude-plugins-official repository. It asks for three things in the README.

**A template.** Under a Configuration heading, the README tells users to create `.claude/my-plugin.local.md` in their project and shows a template. The skill's sample contents are:

```markdown
---
enabled: true
mode: standard
max_retries: 3
---

# Plugin Configuration

Your settings are active.
```

A note follows the template: "After creating or editing, restart Claude Code for changes to take effect."

**The gitignore entries.** The skill says always to add these two lines to `.gitignore` and to document them in the README:

```gitignore
.claude/*.local.md
.claude/*.local.json
```

**A restart procedure.** According to the skill, changed settings require restarting Claude Code, and hooks cannot be hot-swapped within a session. Its sample README text has a "Changing Settings" heading with four steps to follow after an edit: save the file, exit Claude Code, restart with `claude` or `cc`, and the new settings will be loaded.

**Naming to check before publishing.** The path shown to users should obey the skill's naming rules. It takes the form `.claude/plugin-name.local.md`, its first part matches the plugin name exactly, and it ends in `.local.md`, the suffix for user-local files. Three mistakes are listed as things to avoid: a directory other than `.claude/`, inconsistent naming, and `.md` without `.local`, since such a file might be committed.